The service account behind a parking garage operator's help bot gets answers from Claude without trouble, yet the weekly script that fetches consumption and spending figures with the same account isn't permitted to run its calls.

Check the IAM role. Claude Models on Google Cloud (Anthropic managed) has three predefined IAM roles, and `roles/claude.admin` is the only one of them that allows usage calls, cost calls, and calls to the Safety Cases API (beta). Among the predefined roles, the script's identity therefore needs `roles/claude.admin`, and it must send those calls to the base URL without the workspace.

Decide carefully who holds this role, because it has a second use. Enabling HIPAA readiness requires opening the Claude Console with `roles/claude.admin`. That configuration applies to the whole organization and is permanent, with no way for an administrator to turn it off.